**Picking a model for an agent that talks while it renders**

A video editing product runs long render jobs through Claude Managed Agents, and editors want to discuss captions during a render. Before committing to a model, the developer needs one that allows this.

Async tools (beta, header `managed-agents-2026-04-01`) lets an agent continue while tool calls run. It supports these models on the Claude API and Claude Models on Google Cloud (Anthropic managed):

- `claude-fable-5-2`, `claude-fable-5-1`, `claude-fable-5`
- `claude-mythos-5-2`, `claude-mythos-5-1`, `claude-mythos-5`
- `claude-opus-5-6`, `claude-opus-5-5`, `claude-opus-5`, `claude-opus-4-8`
- `claude-sonnet-5-6`, `claude-sonnet-5-5`, `claude-sonnet-5`
- `claude-haiku-5-5`

Claude Platform on AWS offers every one of them apart from the three Claude Mythos models. If the product runs on AWS, the developer picks a Fable, Opus, Sonnet or Haiku model from this list and sets `async_tools` to `{"type": "enabled"}` when creating the session.